Lucía, a paralegal, once saw a memo built from an old summary chart of AI laws. Her company operates in several jurisdictions, and she asks where the requirements in an automated comparison would come from.

Under the reg-gap-analysis skill of the ai-governance-legal plugin, in Anthropic's claude-for-legal repository, research comes before the gap analysis. Claude is told to research the currently operative AI regulatory regimes for the jurisdictions in the user's footprint, the record of what already applies to the company. For each regime it identifies six things:

1. Scope
2. Applicability thresholds
3. Risk-tier definitions
4. Substantive obligations
5. Enforcement mechanism
6. Effective dates

The instruction that answers Lucía reads: "Build the gap analysis from the researched requirements, not from hardcoded reference tables." The skill also warns that the AI regulatory landscape changes quickly.